`Invoice_Parser` fails as an identifier for an Agent Skill on two counts: it has uppercase letters and an underscore, and only lowercase letters, digits and hyphens are permitted. Rewriting it as `invoice-parser` fixes both problems. The author still has to confirm that the label stays within 64 characters, holds no XML tags, and avoids the two reserved words, `claude` and `anthropic`. These limits belong to `name`, which every Skill must supply in the YAML frontmatter of its `SKILL.md` file.